Why would the Anthropic CLI (`ant`) ignore a fresh browser login and authenticate with an old credential? The most frequent reason is a forgotten export in the shell. `ant` checks two environment variables ahead of the profiles saved by `ant auth login`, so an outdated value beats all of them; from version 2.17.0, only a profile given with `--profile` escapes this. Look for the note that `ant` prints on stderr, or see the winning source with:

```sh
ant auth status
```

The two variables to suspect are `ANTHROPIC_API_KEY` and `ANTHROPIC_AUTH_TOKEN`.